**API-added text in async tool results**

With async tools, an application answers a slow custom tool call at once with a running result (`status: "running"`) and sends the output afterward in a late result. The Claude API inserts short text of its own into both kinds of result. That text counts toward input tokens, and in a late result it comes to one or two tokens for each line of the tool's output. The application doesn't write the text and doesn't parse it. Async tools require a model that supports them.